**Q: Our customer's Terraform run for their Cloud Storage bucket failed, and they want to work through the rest of the setup steps themselves. Who owns what here?**

They bring the failure to you, and the remaining steps stay yours. For a customer's Google Cloud Storage bucket with Enterprise Frontier Safeguards (EFS) on Claude Platform, you give the customer three things: the Cloud Storage setup steps, the Terraform file, and the two `terraform` commands from the Claude Console. Those commands carry the customer's user profile ID.

The customer does only the Google Cloud steps, using the file and commands that you gave them. Everything else in the setup steps belongs to your platform organization. Tell them this when you send the materials.